**ECG and cardiac assessments in the clinical-trial-protocol skill**

The clinical-trial-protocol skill in Anthropic's healthcare plugin treats ECG and cardiac assessments as conditional parts of protocol Section 8.2. If ECG monitoring is required, the protocol specifies a 12-lead ECG, names the QTc (corrected QT interval) formula, either Fridericia or Bazett, and defines a QTc prolongation threshold; the example given is QTc >480 ms or an increase >60 ms from baseline. If cardiac assessments are required, an echocardiogram or MUGA scan measures left ventricular ejection fraction (LVEF), and the protocol defines an LVEF decline threshold for dose modification or discontinuation.